**I've seen `Bash(ls:*)` in Claude Code configs. What's the colon for, and can I write `Bash(git:* push)` the same way?**

The `:*` suffix is another spelling of a trailing wildcard. `Bash(ls:*)` and `Bash(ls *)` match the same commands, so either form works for "`ls` with any arguments".

Your second example won't work. Claude Code recognizes `:*` only at the very end of a pattern. In `Bash(git:* push)` the `:*` sits in the middle, so the colon is read as a literal character and the rule won't match git commands. A plain `*` is the form that can appear at the start, middle, or end of a Bash rule.